`/deadlines` and `/client-comms-log` are two skills in the legal-clinic plugin of Anthropic's claude-for-legal repository that supply content to the per-case memos written by `/semester-handoff`. `/deadlines` feeds the pending-deadlines section of each memo. `/client-comms-log` feeds a different part of the memo, the communications history summary, which briefly describes recent contact patterns on the case.